For a job expected to finish in around twenty minutes, a one-hour cap follows the recommended sizing: a few times the expected duration, and less than 24 hours. In Claude Managed Agents (beta), the cap is requested by prompting the agent with wording such as "Give the run a one-hour time limit." The agent then shortens the dynamic workflow run's lifetime, which would otherwise be the default of 24 hours.